At a language school, a teacher mentions in the hallway that someone reported one of the staff's Claude projects, but she can't remember which one. Henrik, who runs the school's IT, would rather look it up than ask around the building.

The Claude Compliance API lists his organization's activities at `GET /v1/compliance/activities`, and the type `claude_project_reported` records that a Claude project was reported. He narrows the feed with the `activity_types[]` query parameter:

```
GET /v1/compliance/activities?activity_types[]=claude_project_reported
```

Each result identifies the reported project by `claude_project_id`, a tagged ID that looks like "claude_proj_01HX...". It also includes an `actor` and an optional `created_at`, which help him match a record to the teacher's story. He can't combine `activity_types[]` with `exclude_activity_types[]` in the same request.